**Surely the fingerprint command shows every CA our Claude Enterprise MCP tunnel proxies can serve? Our last CA swap died halfway, if that matters.**

It matters. A proxy can use an old certificate authority (CA) that the command doesn't print, so a leak check adds CAs to the printed list, with the Owner's help.

Add the old fingerprint from your records when a CA replacement failed or isn't finished, or a CA was lost, and a proxy might still serve the old server certificate. Proxies on added hosts count.

The reverse case exists too. If you went back to the old CA and a proxy, including one on an added host, might still serve a certificate from the new one, add the new CA's fingerprint.